**Q: Does a longer prompt actually delay Claude's response, or does it only cost more?**

It delays it. Every uncached input token adds to time to first token (TTFT), the wait between sending a Claude API request and receiving the start of the reply. The delay recurs on every call that sends the token, so uncached text that rides along on each request in an agent loop is paid for in time again and again.

The word "uncached" matters. With prompt caching, a cache read skips reprocessing the cached prefix of the prompt, which lowers TTFT on calls that read it. How many seconds uncached input adds varies with the model, the workload, traffic load, time of day and the network, so measure it on your own calls.